"Enables 3D visualization of molecular machines in native cellular context" is a suggested one-line framing for cryo-EM tomography. It accompanies an assessment that a technique used by a specialized niche can still have high impact when it is extremely critical to that niche. Both the framing and the assessment come from Optimization Function Selection, a guide to choosing how a research project's impact is evaluated, within the scientific-problem-selection skill of the bio-research plugin in Anthropic's knowledge-work-plugins repository.